**Bug patched, but reopened chats fail again**

*We fixed the code that edited history. Users who resume older saved chats with Claude Sonnet 5.6 still get "The block is bound to a different conversation". I assumed the Claude API remembered that we'd chosen `"drop_block"` for those threads.*

It doesn't remember. The API keeps no record of `thinking.block_binding.prefix_mismatch_behavior` from one request to the next, so `"drop_block"`, which drops invalid thinking blocks, has to go out on every later request in an affected conversation, along with the beta header `anthropic-beta: thinking-binding-controls-2026-08-01`.

Your patch also doesn't repair stored data: a saved conversation still holds the change. Store the setting with each affected conversation so that resuming it sends `"drop_block"` again. You can stop sending it once the invalid blocks are out of that history.